At month end, a treasury clerk for a catering company finds that the operating account's statement still has lines that match nothing in the books. Some look like parts of a payment batch, and others look like entries nobody has posted.

The Arfiti plugin for Claude has a skill for clearing them, named `arfiti-bank-statement-lines`. It works on one bank account, or one card programme, and settles that account's unreconciled statement lines in the Arfiti finance system through the MCP tools. Among the actions its listing names are confirming a payment-batch line and posting a bank entry or a payment through submit. The clerk's batch lines fit the first action and the unposted items fit the second. Because the skill's scope is a single account or card programme, the operating account is one job and the company's cards are another.